# How to Start Using the IP Counsel Plugin

These steps take a new user of `ip-legal`, the intellectual property plugin in Anthropic's claude-for-legal repository, from setup to first results.

**Step 1: Connect a research tool.** The plugin's README advises doing this first, because the citation guardrails depend on it. Skipping it does not stop the plugin from working. The cost is that every citation is tagged `[verify]`, and the reviewer note above each deliverable records that sources weren't verified.

**Step 2: Run the interview.**

```
/ip-legal:cold-start-interview
```

Allow ten to fifteen minutes. The interview writes your practice profile to this path:

```
~/.claude/plugins/config/claude-for-legal/ip-legal/CLAUDE.md
```

That file survives plugin updates, and you edit it directly when something changes. Do not confuse it with the `CLAUDE.md` that ships inside the plugin, which is a template replaced on every upgrade.

**Step 3: Clear a proposed trademark.** Put the mark in quotes after the command:

```
/ip-legal:clearance "APEXLEAF"
```

The clearance skill runs a knockout search (a first screen for conflicting marks) and a first-pass review of likelihood of confusion. Three things come back: a knockout-hit list, a likelihood-of-confusion factor analysis, and flags for attorney review. The result is not a go/no-go decision.

**Step 4: See what is due.**

```
/ip-legal:portfolio
```

The portfolio skill maintains a registration register, renewal deadlines and a status dashboard. This command lists the registrations that have a renewal, affidavit or maintenance deadline in the next 90 days, grouped by urgency.